"Revenue grew 15% to $1.2B" is preferred to "Strong revenue" because an initiation report should lead with numbers. The abbreviation "vs." replaces the word "versus", the prose is direct and concise, informal language is excluded, and the tone remains professional and institutional from start to finish. These style checks appear under Writing Quality in the quality checklist of the initiating-coverage skill, part of the equity-research plugin in anthropics/financial-services.